Ruth runs a heating and cooling business and has not connected her ad account to anything. She downloads a spreadsheet export and wants to know exactly which buttons to press herself.

The ad-manager skill in Anthropic's small-business plugin has a CSV mode, and its Change Playbook keeps the discipline the same there. Claude uses the same approval blocks (short summaries of a proposed change and its monthly cost), the same dollar figures and the same one-change-at-a-time rule. Only the last line differs: instead of "Proceed?", it is a click path. The playbook's example is:

```
To make this change:
  1. Ads Manager, Campaigns tab
  2. Click "Spring Tune-Up"
  3. Edit, then Budget
  4. Change Daily Budget from USD 60.00 to USD 75.00
  5. Publish
```

Ruth follows steps like these herself. Claude is then told to offer to check back in two weeks and read the next export.